`outputStyles` and `workflows` are component keys in a Claude Code plugin manifest (`plugin.json`), and each takes a path or an array of paths. `outputStyles` points to output style files or directories and replaces the default `output-styles/` scan. `workflows` points to workflow `.js` files or directories and replaces the default `workflows/` scan.

```json
{
  "name": "deploy-tools",
  "outputStyles": "./styles/"
}
```